**A typical MCP Apps flow**

MCP Apps are interactive interfaces that a Model Context Protocol (MCP) host renders in an iframe in the chat. After a user asks the agent something like "show me analytics", the exchange runs in this order:

1. The agent sends `tools/call` to the MCP server.
2. The tool result is pushed to the app.
3. The user interacts, and the app sends a `tools/call` request to the agent.
4. The agent forwards it to the server.
5. Fresh data returns through the agent to the app, which updates.
6. The app can send the agent a context update.